`/ai-governance-legal:customize` is the command for the `customize` skill in the AI Governance plugin (`ai-governance-legal`), part of Anthropic's GitHub repository anthropics/claude-for-legal. The skill offers guided customization of the AI governance practice profile, the configuration that records a team's positions and preferences. It lets a user change one thing in that profile, such as a risk posture or an escalation contact, without going through the whole cold-start interview (the plugin's first-run setup) again and without editing YAML by hand.